**Claude Code installer killed: exit code 134 on my Mac, 132 on another box. What do these map to?**

Each code points to a separate known problem. When the macOS/Linux install script prints `Installation was killed before it could finish`, exit code 134 on macOS corresponds to the `dyld: cannot load` error, so troubleshoot it as that issue. Exit code 132 corresponds to the `Illegal instruction` error, so follow the fix for that one.

The operating system matters for 134. The `dyld: cannot load` mapping holds only on macOS. If you get 134 on Linux, open an issue at https://github.com/anthropics/claude-code/issues and include your operating system and the full installer output.